Ad Library by Markifact is a plugin offered in the Claude marketplace. The developer is Markifact. Once added to Claude, the plugin lets a user search the Meta Ad Library, which covers ads on Facebook and Instagram, along with other ad libraries, without leaving Claude. The marketplace page for the plugin carries an "Add to Claude" button for installing it.